**I've got samples from several sequencing runs that I want to merge with scVI. Do I tell it about the batches when I train, or somewhere earlier?**

Earlier, at the setup step. For integration, the scvi-tools skill in Anthropic's bio-research plugin says to specify `batch_key`, and its code does so when the AnnData object is set up for the model:

```python
scvi.model.SCVI.setup_anndata(adata, layer="counts", batch_key="batch")
```

The value `"batch"` is the key under which the batch information is found in this example, and `layer="counts"` selects the layer of raw integer counts that scvi-tools models require. The skill lists batch information as one of its three critical requirements, next to raw counts and selection of 2000-4000 highly variable genes.